**What publishes to `efs-cases`, and what listens**

`efs-cases` sits between a platform's Cloud Storage buckets and its alerting tools in Enterprise Frontier Safeguards (EFS, beta) for Claude on Google Cloud. On the publishing side are the bucket notifications for the `review-cases/` and `review-notices/` prefixes. Once they are configured, every new file and every updated file under those prefixes sends a message to this Pub/Sub topic. On the listening side is a Pub/Sub subscription, which the platform creates for its ticketing or on-call tool in order to receive alerts.